Two Claude conversations power a theater's box-office tool: one tallies ticket sales and the other drafts the weekly summary. The developer expected the second to read the file that the first had saved, but each conversation started its own sandbox and the file isn't there.

That is how the Claude API's code execution tool is built. Each container, the sandbox where Claude runs commands, has full isolation from the host system and from other containers. File access is limited to the workspace directory only. Containers are also scoped to the request's workspace, in the same way as the Files API.

For the summary step to see the tally, both requests need to use one container. The developer takes the `id` from the first response's `container` object and sends it in the second request's top-level `container` parameter, making both requests from the same workspace.